**Q: Which request and result types can go into the MCP multi round-trip maps? I need the TypeScript.**

MCP proposal SEP-2322 (created 2026-02-03) allows three request types and three matching result types, covering sampling, elicitation and listing roots. Its TypeScript schema defines each as a union and wraps it in a string-keyed map:

```typescript
export type InputRequest =
  CreateMessageRequest | ElicitRequest | ListRootsRequest;

export interface InputRequests {
  [key: string]: InputRequest;
}

export type InputResponse =
  CreateMessageResult | ElicitResult | ListRootsResult;

export interface InputResponses {
  [key: string]: InputResponse;
}
```

`InputRequests` holds what the server asks of the client, and `InputResponses` holds what the client sends back. These definitions come from a Final proposal preserved as a historical record, so later protocol changes are not reflected in them. The current MCP specification is authoritative.